**Submitting many Claude requests at once from Ruby**

*New to the Claude API here. I have a pile of prompts and heard I can hand them over as one job. What does that call look like in the Ruby SDK?*

The feature is Message Batches, and the call is `client.messages.batches.create`. It takes a `requests:` array. Each element has a `custom_id`, which is your label for that request, and a `params` hash with the message parameters such as `model`, `max_tokens` and `messages`.

```ruby
batch = client.messages.batches.create(
  requests: [{
    custom_id: "request-1",
    params: {
      model: :"claude-opus-5-6",
      max_tokens: 16000,
      messages: [{ role: "user", content: "Summarize climate change impacts" }]
    }
  }]
)
```

Add one hash to `requests:` per prompt. The `custom_id` comes back on each result, which lets you match answers to prompts.